`/pre-meeting`, the client review prep skill in Anthropic's Claude for Financial Advisors plugin, makes Claude's own tools the deciding test of whether a system such as a CRM or portfolio platform is connected. A system counts as connected and callable if its tools appear in Claude's tool list or come back from a `ToolSearch` on the system's own name. In sessions that offer `ToolSearch`, a system's tools can be held back until it loads them, so Claude is told to search by name for every data source not already listed. In sessions without it, nothing is held back and the tool list is complete.